**$16 and $80 per million tokens**

A rate of $16 per million input tokens and $80 per million output tokens buys output from Claude Fable 5.2 that is as much as 2.5 times faster. At those rates, one million tokens in and one million tokens out come to $96. These are the prices that Anthropic announced on November 9, 2026 for Fast mode on Fable 5.2.